Helper requests are calls that Claude for M365, Anthropic's Office add-ins, sends in addition to chat messages. They go to the same model endpoint that the deployment uses for chat. In every Office app they have three jobs: summarizing a long conversation, writing the status line that appears while Claude thinks, and checking an entry before Claude saves it, the last only when memory is on. Word, PowerPoint, and Outlook have further helper requests of their own.